**Rotating a secret isn't really changing the endpoint, so surely a developer can do that for a Claude organization webhook?**

A developer can't. For organization webhooks (beta on the Claude API, header `webhooks-2026-10-07`), replacing a signing secret belongs to the same permission group as creating, updating, and deleting endpoints. You can do it in two ways:

- Use an Admin API key, which can make every endpoint management request.
- Use an `org:admin` access token, a personal key, or a service account key whose account has the `admin` organization role.

The `developer` role allows listing and getting endpoints and nothing more. Personal and service account keys must be scoped to the organization, and an `org:admin` token scoped to a workspace other than the default workspace can't make any of these requests.